Two steps in a fixed order put Claude Managed Agents to work from Go code: first an agent is created, then a session is started against it. Skipping the first step is not possible, because a session is no substitute for an agent and only names one through its `Agent` parameter. In a program that provisions its resources through the Anthropic Go SDK, the method that performs this first step is `client.Beta.Agents.New()`. Its result includes `agent.ID`, the value that the later `client.Beta.Sessions.New` call refers to.